Six skills divide the Cypress testing work that one Claude marketplace plugin handles. Writing and fixing tests falls to `cypress-author`, and explaining them to `cypress-explain`. Cypress Cloud data is reached through `cypress-cloud-cli` or `cypress-cloud-mcp`, official documentation through `cypress-docs`, and an open-mode session through `cypress-tap`. All six come together in the plugin named Cypress on claude.com.